# Requirements for middleware that sits between an app and a fallback credit retry

Proxies and request middleware often rewrite bodies. With fallback credit (beta), where a retry on a fallback model redeems the token from a Claude refusal, some rewrites break redemption. Middleware on that path has to meet these requirements.

**R1. Reserialization is permitted.** The API parses both requests before comparing them, which makes key order and whitespace irrelevant.

**R2. Matched fields pass through untouched.** They are `messages`, `system`, `tools`, `tool_choice`, `mcp_servers`, `container`, `context_management`, `cache_control`, `thinking` and `output_config`. The limited exceptions concern `thinking`, `output_config.effort` and `output_config.task_budget`, and the application decides on those.

**R3. Routing fields may be rewritten.** These are `model`, `service_tier`, `metadata`, `stream`, `max_tokens` and `stop_sequences`.

**R4. `fallbacks` is stripped** from every retry.

**R5. History filters are switched off.** Blocks of type `thinking`, `redacted_thinking` and `connector_text` in earlier turns stay, as the API deals with them.

**R6. Streams are relayed to the end.** `fallback_credit_token` and `fallback_has_prefill_claim` come in the final `message_delta`. The second field can be absent on some cloud platforms when a token is present, so it isn't validated as required. A token returned by a refused retry is relayed too.

**R7. Refused output is cleaned in a fixed order** when the retry continues it. Client `tool_use` blocks without a `tool_result` go first. A `fallback` block from an earlier server-side fallback goes next, unless the retry sends the `server-side-fallback` beta that the block requires. Trailing whitespace on a final `text` block goes last.

**R8. The refusal reason is read from `stop_details.explanation`.** For a continuable token, `content` is purely the model's output.